**Why an in-session policy error asks you to restart Claude Code**

The same policy-loading failure reads differently depending on where you meet it. From the shell on v2.1.296 or later, a failed request opens with `Cloud sessions aren't available:` and names its cause. Within a running Claude Code session you instead get `Couldn't verify your organization's policy for cloud sessions.`, followed by `Check your network connection, then restart Claude Code and try again.` That in-session wording comes from commands that require cloud sessions, such as `/web-setup` and `/teleport`.